Before writing any code, Rashid, a technical lead at a property management firm, wants to sketch on a whiteboard how a tenant's question will flow through an assistant that can call the firm's own functions.

The multi-turn tool workflow on the Claude API has five steps:

1. Send the tenant's message to Claude along with the available tools.
2. Receive Claude's response, which may contain text, tool requests, or both.
3. Execute every requested tool in the application and build a tool result block for each one.
4. Send those results back to Claude as a user message.
5. Repeat from the call to Claude until it gives a final answer.

Rashid marks the exit on his diagram: the response's `stop_reason` is `"tool_use"` while Claude wants tools, and any other value ends the loop.